**Anti-laziness guidance after migration**

Anti-laziness guidance is prompt text that was added to get more effort out of earlier Claude models, either by urging thoroughness or by pressing for more aggressive tool use. Claude 4.6 models are more proactive than those predecessors. Instructions that previous models needed might cause a Claude 4.6 model to overtrigger, meaning it responds to them more than intended. When migrating, find this guidance in your prompts and reduce it.